Whether a Claude Messages API request can have its refusal retried by the API depends on the model. In the Sonnet family, Claude Sonnet 5.6 and 5.5 qualify. Among Opus models, the list is Claude Opus 5.6, 5.5 and 5. Claude Fable 5.2, 5.1 and 5 are included, along with Claude Mythos 5.2 and 5.1. For an unlisted model, client-side fallback, in which the SDK retries, is the alternative. These ten make up the supported list for server-side fallback, a beta feature.